Ibrahim's code-audit job, which fans work out to subagents in Claude Code, logged `Budget limit reached`, and its background subagents ended early. His command was:

```bash
claude -p --max-budget-usd 5.00 "query"
```

This is the print-mode spending cap at work. Once estimated spend reaches the `--max-budget-usd` amount, any attempt to spawn another subagent fails with that message, and Claude Code stops the background subagents that are still running. Both enforcement behaviors need Claude Code v2.1.217 or later.

He now wonders whether picking the audit up again will hit the limit at once. It won't on account of the earlier spending: when he returns to a conversation with `--continue` or `--resume`, totals restored from previous runs are not counted toward the cap.